**Q: We want MCP over a Unix domain socket rather than a child process. Do we need to design our own framing?**

A: You don't. The wire format of the Model Context Protocol (MCP) stdio transport, specification version 2026-07-28, is one newline-delimited JSON-RPC message per line over a reliable bidirectional byte stream. It works unchanged over Unix domain sockets, TCP connections, or any similar channel. A custom transport built on such a stream SHOULD reuse that framing along with the stdio message rules. Only four subprocess-specific aspects need an equivalent suited to your channel: launching the server, `stderr`, shutdown by closing the stream, and process restart. Standard streams remain the canonical channel, but nothing in the binding depends on them except the process lifecycle.